`rtms` is the module name of the Python SDK for Zoom RTMS, which delivers live media from meetings, webinars and Video SDK sessions. In the partner-built Zoom plugin's RTMS SDK quickstart (anthropics/knowledge-work-plugins), a function decorated with `@rtms.onWebhookEvent` receives the webhook as a dict and reads `event` and `payload` from it. `rtms.run()` starts the webhook server's main loop, and the example first calls `load_dotenv()` to load environment variables.

```python
import rtms
from dotenv import load_dotenv

load_dotenv()

@rtms.onWebhookEvent
def handle_webhook(webhook):
    event = webhook.get('event')
    payload = webhook.get('payload', {})

if __name__ == '__main__':
    print('Webhook server running...')
    rtms.run()
```